When Claude Code still won't install or sign in and the standard fixes haven't helped, gather the details a report needs: the complete error output, the command you used to install, and the operating system you're on. The problem may already be a known one, so it's worth checking existing reports. Both checking for known issues and filing a new one with those details happen on GitHub at https://github.com/anthropics/claude-code/issues.